**Q: I'm new to evals and I'm staring at a pile of failed cases from a Claude extraction prompt. How do I make sense of them?**

Group them two ways: by the kind of input each case is, and by the output field it got wrong. Failures that cluster on one kind of input and one field usually share a cause, such as something the prompt left out.

Claude Academy's Introduction to Evals course did this in an August 2026 demo with 30 typical reports, 10 multi-project reports and 10 reports with no risk section. Claude Haiku 4.5 failed 8 cases. Three were typical reports wrong on `schedule_status`, and five were no-risk-section reports wrong on `top_risk`. That cluster of five pointed to a gap in the prompt. Newer models will score differently.